**What to check when a Claude Tag custom connector won't save**

Two inputs deserve the first look when a custom connector in Claude Tag fails to save. One is **Allowed websites**, where every host entered has to follow the host rules. The other, for **OAuth 2.0 JWT bearer** credentials only, is the private key: it must be RSA, PEM-encoded, and free of a passphrase. You have to check these yourself, since no cause is given in the error text: "Failed to create egress credential. Check your inputs and try again."